Evals, as defined in Anthropic's article "The path to an AI-native SDLC" (December 17, 2026), are test cases that define correct results for a team. The article advises a team to look for them in its own repos. Building a small eval set belongs to Step 1 of the article's three steps for moving toward an AI-native software development lifecycle (SDLC), the step in which an organization agrees on its overall targets.